At two in the morning, a duty manager at a logistics firm sees that parcel tracking has stopped updating. He needs to know which engineer is responsible tonight, and he wants the outage formally opened and kept up to date. His company uses Grafana Cloud.

The Grafana Cloud plugin for Claude, whose marketplace listing says it lets Claude investigate incidents, includes tools for both needs. For on-call work, meaning the rota of people who respond to problems, it lists `get_current_oncall_users` and `get_oncall_shift`. For incidents it lists `create_incident`, `get_incident`, and `add_activity_to_incident`.

Going by the names, `get_current_oncall_users` matches his question about who is on call now, `create_incident` opens the record, `add_activity_to_incident` adds to it, and `get_incident` retrieves it. To use them he needs the Assistant Cloud MCP User role, which Editor or higher has by default.